**`coworkEDRIntegration` and `coworkEDRIntegrationVendor`**

`coworkEDRIntegration` is a beta string policy key for Claude Desktop that holds the full path of an EDR vendor's signed sensor package on the user's computer. It isn't set by default, and no package is installed while it is unset. `coworkEDRIntegrationVendor`, also a string with no default value, holds the EDR vendor's ID in lowercase. Team and Enterprise administrators use the keys to run their EDR sensor in Claude Cowork. On Windows, both go under `HKEY_LOCAL_MACHINE\SOFTWARE\Policies\Claude`.